**Q: A colleague said Alberta's government used AI on its security problems and saved a huge amount of time. Where does that come from, and what was actually claimed?**

The claim appears in a testimonial on Anthropic's Claude for government page, which does not name the speaker. It says Albertans trust their government with sensitive information and that protecting it is the government's responsibility. The line about time reads: "By using AI to find and fix vulnerabilities across our systems, we accomplished in hours what would have taken years." The speaker calls this "what responsible government looks like in the AI era." The hours-versus-years comparison is the speaker's own claim about Alberta's government.